**One channel ID in two response fields**

Code that logs which Slack channel was taken out of Claude Tag can read either of two fields, because they carry the same `slch_` value:

```json
{
  "type": "slack_channel_deleted",
  "slack_channel_id": "slch_011CZkZmRt4vNq8sHbYw2KdX",
  "id": "slch_011CZkZmRt4vNq8sHbYw2KdX"
}
```

Here `id` matches `slack_channel_id`, and the `type` value `slack_channel_deleted` confirms the removal. This body is the successful response of the Remove Slack Channel request in the Claude Tag API, a beta open only to Claude Enterprise organizations.